Picking the right procedure after an MCP tunnel credential leak in Claude Enterprise takes two questions, asked in a fixed order. First, does the tunnel's page lack a **Connect tokens** section, or display a **Beta token** or **Beta** badge? A yes sends you to the research preview tunnel response. Second, might the exposure reach both setup and connect tokens, an Owner's account, a host, stored keys or anything else? A yes there means checking the criteria for a compromise response.